**The tools I mock for `claude plugin eval` don't have the descriptions or parameter schemas of my actual MCP server. Can I make them look like the real ones?**

Yes. Save the real server's `tools/list` response and put it in an optional file named `_tools.json`, beside the tool files in that server's directory of your Claude Code plugin eval suite:

```text
mocks/
  tracker/
    _tools.json
    get_issue.md
```

With the file present, mocked tools carry their real descriptions and input schemas. Without it, they get a permissive placeholder. The `_tools.json` file supplies how the tools are described, while the answers still come from the `<tool>.md` files under `mocks/<server>/`, or from `_server.md`, the single agent mock that covers several tools.